A customer told of nonconforming parts learns which part and revision are affected, how many were shipped and in which shipments. The notice explains the problem plainly against the cited requirement and makes a request, usually that the receipt be quarantined and that the customer confirm whether any parts were installed or shipped on. It also states the plant's own action, says when the next update will come, and carries the NCR (nonconformance report) reference. These are the contents that `ncr-writeup`, a skill in Anthropic's Claude for Manufacturing plugin, lists for its escape notification draft.